# Migration memo: a legacy `functions` integration pointed at Claude

To: agent team
Re: running the old function-calling service on Anthropic's OpenAI SDK compatibility layer

Our service still declares callable functions in `functions`, records assistant turns with `function_call`, and returns results under the `function` role. OpenAI has deprecated `functions` and recommends `tools`. The compatibility layer handles both styles, so the Claude trial can start before any rewrite.

**Definitions.** Under `functions[n]` and under `tools[n].function`, the layer fully supports `name`, `description` and `parameters`. It ignores `strict` in both places, so moving to `tools` does not add schema enforcement. That comes from structured outputs in the native Claude API.

**Assistant turns.** Both `function_call` and `tool_calls` are fully supported, along with string content and `text` parts. Stored `refusal` parts, `refusal` fields and `audio` fields can stay in the history; the layer ignores them.

**Result messages.** The two roles differ:

| | `function` role | `tool` role |
| --- | --- | --- |
| Supported content | String | String or `text` parts |
| `name` | Required, value ignored | Ignored |
| `tool_call_id` | Not a field of this role | Fully supported |

A cleanup that strips `name` from every message would therefore remove something that `function` messages must carry, even though the layer does nothing with the value.

**Forced calls.** If we adopt `tool_choice`, note its limits. Some Claude models return a 400 error when a call is forced, whether by `"required"` or by naming a function. Those models take `"auto"`.